In a subtitle editor for short films, a request to reword one "Come on." changed that line in three scenes. The code simply replaced every occurrence of the text Claude supplied.

An implementation of the text editor tool on the Claude API should make sure each `str_replace` replacement matches exactly one location in the file, which avoids unintended edits. `str_replace` swaps `old_str` for `new_str`, so the application counts matches of `old_str` first and writes only when the count is one. With several matches, it returns an error to Claude in the `tool_result`:

```json
{
  "type": "tool_result",
  "tool_use_id": "toolu_01A09q90qw90lq917835lq9",
  "content": "Error: Found 3 matches for replacement text. Please provide more context to make a unique match.",
  "is_error": true
}
```

With zero matches, the content can read "Error: No match found for replacement. Please check your text and try again."